Forty-eight rows, with Markdown allowed, is the capacity that Claude Code 2.1.301 gave a mod's tree drawn above the question dialog in VS Code, the desktop app and the mobile apps; in the terminal the limit stays at 12 plain rows. Terminal mods gained multi-line text entry in that version. A new line comes from Shift+Enter or from typing a backslash before Enter, and Enter alone submits. This field is produced by adding `rows` to the mod's `Input`.